**ListSkills, GetSkill, ListVersions, GetVersion: the read endpoints**

These four names cover every `GET` endpoint in the Claude Skills API.

```http
GET /v1/skills
GET /v1/skills/{skill_id}
GET /v1/skills/{skill_id}/versions
GET /v1/skills/{skill_id}/versions/{version}
```

In the order shown, ListSkills lists skills, GetSkill returns one skill's details, ListVersions lists the versions of a skill, and GetVersion returns one version. Two of them are list calls and two fetch a single object. The Skills API is out of beta, so the requests carry an API key and `anthropic-version` without any beta header.